**I'm scripting a read-then-replace of a Claude Tag Bundle's GitHub repos. I assume access the read doesn't show survives my update?**

That assumption is right, apart from one exception. In the beta Claude Tag API, Update Bundle Repositories (`POST /v1/organizations/claude_tag/bundles/{bundle_id}/repositories`) leaves as it is any access that a read of the Bundle's repositories does not return. The read omits access to a personal account's repositories and access that Claude's GitHub App cannot use now.

The exception involves an `owner/*` entry. Adding `owner/*` removes access to a repository that Claude's GitHub App no longer reaches in that GitHub organization, even though the read did not show that access.